**New to this. When I pull a usage report for the Claude API, do I get one token total or something more detailed?**

You get a breakdown. Every row returned by `GET /v1/organizations/analytics/usage`, part of the Usage and Cost Analytics API, separates tokens into five fields:

- `uncached_input_tokens`: input that was not cached
- `cache_read_input_tokens`: input read from the prompt cache
- `cache_creation.ephemeral_5m_input_tokens`: input written to the 5-minute cache
- `cache_creation.ephemeral_1h_input_tokens`: input written to the 1-hour cache
- `output_tokens`: tokens the model generated

The split matters because cost-optimization levers act on exactly these quantities. Comparing `cache_read_input_tokens` with uncached input, for instance, gives your real cache hit rate.